**Multi-turn conversations with the Anthropic API: who holds the state**

A multi-turn conversation is an exchange of several messages in which Claude can draw on what was said earlier. With the Anthropic API, the developer is responsible for making this happen. Claude and the API keep no history, so the conversation state, meaning the record of the messages exchanged so far, has to be handled in the developer's own application. That application stores the messages locally and supplies them to Claude on each request.